**Platform clients for the Anthropic C# SDK**

After a merger, a furniture retailer's product-question bot has to reach Claude through Foundry, because the parent company runs its models there. The C# developer types the class name he expects, and nothing in the project's installed packages matches it.

The Anthropic C# SDK ships its platform clients as separate NuGet packages, so the one for the target platform has to be added to the project. There are four namespaces, each with its own client class:

| Namespace | Client class |
|---|---|
| `Anthropic.Bedrock` | `AnthropicBedrockMantleClient` |
| `Anthropic.Vertex` | `AnthropicVertexClient` |
| `Anthropic.Foundry` | `AnthropicFoundryClient` |
| `Anthropic.Aws` | `AnthropicAwsClient` |

For the furniture bot, that means installing the Foundry package, writing `using Anthropic.Foundry;` and working with `AnthropicFoundryClient`. Bedrock's class name differs from the pattern by including `Mantle`, and `Anthropic.Aws` is a distinct namespace from `Anthropic.Bedrock`.